**Q: We already have an established engineering setup and don't want to start over. Does Anthropic's semiconductor webinar say anything about fitting Claude Code into that, or about what's coming next?**

Both topics are on the agenda of "Claude Code for Semiconductor Teams," the on-demand webinar from Anthropic's Applied AI team. For integration, the session covers how to bring Claude Code into an existing engineering environment using MCP (Model Context Protocol) servers. For the outlook, it addresses where Claude's capabilities stand for semiconductor use cases and what is on the roadmap. The webinar is an open AMA (ask-me-anything) with Eric Burns, Mahima Rupakula and Jeff Garcia, and the direction of Claude's capabilities is also one of the subjects that attendees were invited to ask about.